A sales operations developer runs a small scheduled job that signs a token, trades it for an access token at a CRM vendor and hands the result on to Claude Tag sessions. A Claude Tag Bundle credential with `auth.type` of `"oauth2_jwt_bearer"` does that work. It sends an access token that Claude Tag gets with a signed JWT (RFC 7523) from `token_endpoint`, the HTTPS URL that exchanges the JWT for an access token. The fields `audience`, `issuer`, `scope` and `subject` set the JWT's `aud`, `iss`, `scope` and `sub` claims, and null for `scope` or `subject` sends none.

He adjusts an existing credential with the Claude API's beta Update Bundle Credential endpoint, including `private_key` because other `auth` fields change:

```json
{
  "auth": {
    "type": "oauth2_jwt_bearer",
    "private_key": "<PEM RSA private key>",
    "audience": "https://login.example.com",
    "issuer": "crm-client-id",
    "subject": null,
    "token_endpoint": "https://login.example.com/token"
  }
}
```